A machine learning engineer is designing an assistant that finds company files and turns them into presentations. He wonders whether one model should handle every step or whether the steps should be split.

The Box Agent, Box's AI agent, splits them. According to Anthropic's Box case study, Box routes work across Claude models by difficulty. Claude Sonnet typically interprets the user's request, searches Box for relevant source files and assembles context. File generation often goes to the more capable Claude Opus model. The case study names the two models without version numbers, and it describes the routing with the words "typically" and "often". When a user asks for a slide built from files in Box, Sonnet would usually gather the material, and Opus would often produce the document, because producing a document that looks right demands more from the model.